Eight stages carry a Zoom Video SDK app on macOS from start to finish. The app fetches a token, initializes the SDK and attaches delegates, and only then joins the session. Next it starts the camera, mic and share, and processes participant and media events. Finally it leaves the session and cleans up windows and SDK resources. This chain is the flowchart on the macOS Lifecycle Workflow page of the Zoom plugin for Claude, found in Anthropic's knowledge-work-plugins repository.